Before implementing a call to the Zoom Mail API, a developer should look up the exact scopes on the Zoom API Hub page for that operation. The reason is that each operation defines its own scope names, and those names are frequently granular. This advice comes from the Mail reference file in the partner-built Zoom plugin for Claude, found in Anthropic's knowledge-work-plugins GitHub repository.